**v2.0 (login.microsoftonline.com): a Token issuer choice**

**v2.0 (login.microsoftonline.com)** is an option in the **Token issuer** selector, shown in the Claude Console's **Connect workload** wizard under the **Microsoft Entra** tile. Pick it when the Microsoft Entra tokens your workload will exchange for Claude API access are v2.0 tokens. It is not preselected. The selector starts on v1, a default meant for tenants whose existing app registrations emit v1.0 tokens, so a v2.0 setup has to switch it by hand.